To trace problem calls, a car-rental chatbot's developer stamps each Claude API request with a homemade code. When one reply has to be reported to Anthropic, the developer looks for an identifier that came from the API instead.

Most methods in the Anthropic TypeScript SDK (`@anthropic-ai/sdk`), `client.messages.create()` among them, return an object with a `_request_id` property. The SDK fills it from the `request-id` response header, and it is the value to include in a report to Anthropic. It lives only on the top-level object. Nested objects, such as a content block, lack it, and so do messages assembled from a stream. Logging it right after the call keeps it available.

```typescript
const message = await client.messages.create({
  max_tokens: 1024,
  messages: [{ role: "user", content: "Can I return the car in another city?" }],
  model: "claude-opus-5-6"
});
console.log(message._request_id); // req_018EeWyXxfu5pfWkrYcMdjWG
```